**Questions and Answers: MCP 2026-07-28 for Teams Connecting Internal Tools to Claude**

*How widely used is the Model Context Protocol (MCP)?*
Anthropic reported on July 28, 2026 that monthly SDK downloads for MCP had recently surpassed 400M, which was a 4x increase that year. It characterized MCP as the industry standard for connecting AI agents to applications.

*How important is the MCP 2026-07-28 release, and had anyone built on it before launch?*
Anthropic ranked it among the most significant MCP spec releases to date. The company also said that companies across the ecosystem had been building on the new spec since beta, alongside the MCP community.

*Does it work with an existing enterprise identity system?*
The release hardened authorization so that it aligns with production OAuth 2.0 and OIDC deployments. MCP servers can connect to systems like Entra or Okta with no workarounds.

*Can Claude reach an MCP server that is inside a private network?*
Yes, through MCP tunnels, which were in research preview when Anthropic described them in July 2026. They link Claude to MCP servers within a private network while keeping those servers off the public internet.

*What network changes do MCP tunnels avoid?*
Teams can bring internal tools to Claude without adding inbound firewall rules, without creating public endpoints, and without IP allowlisting on the origin.